Four security rules are among SumUp's best practices for payment integrations. API keys stay on the server side, raw card data is not handled, checkouts are created server-to-server, and transaction references are unique so that duplicates are prevented. The Claude plugin marketplace listing on claude.com says these practices are enforced throughout development by the SumUp plugin.